Devi, a platform engineer, has committed her company's brand files to a repository and now needs something that tells Claude Desktop on third-party (3P) which plugins the repository offers. For design systems, the brand folders Claude follows in designs and slides, that job belongs to `.claude-plugin/marketplace.json`:

```json
{
  "name": "acme-brands",
  "owner": { "name": "Acme" },
  "plugins": [
    {
      "name": "acme-design-system",
      "source": "./acme-design-system"
    }
  ]
}
```

The top-level `name` is the marketplace's name and `plugins[].name` is the plugin's name; neither may contain spaces. `owner.name` holds the company or team. `plugins[].source` points to the plugin's folder. The brand team keeps its files elsewhere, and Devi had planned to link them in as a Git submodule, but that isn't allowed: the folder has to be in the same repository as the marketplace.